A job board uses Claude to tag postings by seniority and field. Most postings are obvious, yet the logs show the model deliberating at length over "Senior Accountant," and that deliberation is billed as output tokens.

The control that fits on Claude Platform is effort. Lowering the effort level changes thinking, Claude's reasoning before an answer, in two ways: it happens less often, and it runs for less time. Fewer thinking tokens mean a smaller output bill.

The risk lies in the hard cases, such as a posting that blends three roles, where quality can fall at a lower level. The way to choose is to compare levels on the job board's own prompts. The developer can run a sample of easy and ambiguous postings at each level, check the tags, and read `usage.output_tokens_details.thinking_tokens` to see how much thinking each level used.